**Q: I'm new to quoting. Customers keep asking why a bigger order costs so much less per piece. Does anything in a Claude for Manufacturing quote help me answer?**

A: Look at the setup line. Setup is the one-time cost of preparing a machine for the job, amortized (spread) across the quantity. The plugin's quote-build skill calls it the single most important line for understanding a make-to-order quote, because it is why unit price drops sharply with volume and why quantity breaks exist at all. The skill shows setup twice: as a total, and as its per-unit contribution at each quantity. Those two numbers together explain the entire shape of the price curve to a customer who asks.